The `openssl s_client` HTTPS check for the Claude Desktop older-servers change (Claude for Government and Claude Desktop on third-party, or 3P) is read in a fixed order.

```bash
openssl s_client -connect git.example.com:443 \
  -cipher ECDHE+AESGCM -groups P-256:P-384:P-521 \
  </dev/null 2>&1 | grep -E 'Cipher is|sigalg'
```

The first match applies: no output, then `Cipher is (NONE)`, then a `sigalg` value starting with `dsa` or `DSA`, then `Cipher is` followed by a cipher name. The last result means the server needs no change. No output means the check didn't run or didn't reach the server; run it without the `| grep` part to see the error.